**Getting Claude Code to run commands in the right Python environment**

To have Claude's builds and tests run inside your project's Python environment, prepare the shell first and start Claude Code second. Each command from Claude Code's Bash tool is separate from the others at the shell-process level, and environment variables set with `export` in one command don't reach the following one. The step to take is to activate your virtualenv or conda environment ahead of launch. Other variables that must persist across Bash commands go in the shell script named by `CLAUDE_ENV_FILE`.